Tracking a deal through a sales pipeline without leaving a Claude conversation is one of the uses that the Claude marketplace lists for a customer relationship management (CRM) plugin. In the same conversation, a user can also look up records, narrow them with a filter on any field and manage their workspace. The plugin that offers these capabilities is Lightfield, which connects Claude to the CRM of the same name.